**`helm get manifest` and the `SandboxTemplate` API version**

`helm get manifest` reveals which Agent Sandbox API an install of the self-hosted Claude Managed Agents sandbox chart uses on Google Kubernetes Engine (GKE):

```bash
helm get manifest cma --namespace cma
```

In the output, read the API version of the `SandboxTemplate` object. A value of `v1alpha1` means that the sandboxes need to migrate to `v1beta1`. Run the check for every environment, substituting that environment's own Helm release and namespace for the two `cma` values.